Weeks after testing an agent that drafts podcast show notes, a developer notices that the record of every trial conversation is still there, including the throwaway ones. He had expected them to clear out unprompted.

This is how Claude Managed Agents (beta, header `managed-agents-2026-04-01`) works. A session is a stateful resource, and its transcript persists until you delete it. For that reason the product is not eligible for zero data retention (ZDR). The single exception is self-hosted Managed Agents under Legacy ZDR.

Cleanup is the developer's job. He should first store any session events worth keeping in his own logs, then delete the sessions he no longer needs. Moving the agent's tools between a cloud environment and a self-hosted sandbox does not change how long Managed Agents keeps session history.